All of a ticketing startup's other services keep their passwords and keys in Google Cloud's secrets service. The exception is the refund-handling agent: the credentials in its vaults sit in the database of a self-hosted Claude Managed Agents server. The platform engineer wants them in the same place as the rest.

`secret_store.type` picks the secret manager that holds vault credentials. It has no default, and without it those credentials stay in the database. Four values are available: `aws_secrets_manager`, `gcp_secret_manager`, `azure_key_vault`, and `hashicorp_vault`. The matching environment variable is `CMA_SECRET_STORE__TYPE`.

```yaml
secret_store:
  type: gcp_secret_manager
  prefix: cma-
  project: ticketing-prod
```

Choosing a type makes `secret_store.prefix` required, and `gcp_secret_manager` also requires `secret_store.project`. The YAML settings file only names the store. The server's own credentials never go in that file: it reads them from environment variables or from the identity that the cloud attaches to the host.